When a whole team should share the same Claude Code skill, and each person who clones the repo should get it automatically, the skill has to be checked into version control next to the code. Claude Code supports this with project skills: place the skill's folder in `.claude/skills` under the repository's root directory and commit it.